Wind-farm inspection summaries get stamped "complete" the moment the C# loop runs out of things to read, and some turn out to be unfinished. With Claude Managed Agents (beta), a stream can end before the turn does. Track completion in a `done` flag that only two events set: a terminated event, or an idle event whose stop reason doesn't require action. If `await foreach` exits with the flag false, reconnect, and don't send the message again. Logging the stop reason and `StopDetails` shows why the session went idle; the details can show a refusal.

```csharp
bool done = false;
await foreach (var e in stream.Enumerate())
{
    if (e.Value is BetaManagedAgentsSessionStatusIdleEvent idle)
    {
        Console.WriteLine($"{idle.StopReason.Type.Raw()} {idle.StopDetails}");
        done = idle.StopReason.Value is not BetaManagedAgentsSessionRequiresAction;
    }
    else if (e.Value is BetaManagedAgentsSessionStatusTerminatedEvent) done = true;
    if (done) break;
}
if (!done) throw new IOException("Stream closed early; reconnect.");
```

`stream` is the session's open event stream.